A Python developer at an online tutoring company wants to see everyone who received a lesson-planning plugin that one tutor built. She has started writing a `while` loop to track pages by hand.

The Python SDK makes that loop unnecessary. In the Claude Enterprise Plugins API, a share records who the owner of a member-owned plugin has shared it with, and `shares.list` takes the plugin ID:

```python
client = anthropic.Anthropic()

shares = client.organization.plugins.shares.list("plugin_01Mr2wP7sU3aJ8vX5cY6nS9t")

# Automatically fetches more pages as needed.
for share in shares:
    print(f"plugin_id: {share.plugin_id}")
```

Iterating with `for share in shares:` fetches further pages automatically. The call needs an Enterprise Admin API key with the `read:plugins` scope, and the plugin must be member-owned, since an organization-owned plugin returns `404`.